**Our Console org sits under a parent organization. Once it has EFS, do the sibling orgs start logging through the Compliance API?**

Not through the parent relationship. When a Claude Console organization with Enterprise Frontier Safeguards (EFS, in beta) has a parent organization, the Compliance API doesn't spread up to that parent or across to the other organizations under it. A separate link does matter: accepting the EFS terms turns on the Compliance API for any other eligible organization linked to your Verification Portal profile.

Within the organization that has EFS, for example one on Claude Models on Google Cloud (Anthropic managed), the Compliance API records activity, and you can't turn it off yourself.